Late in the month, a data analyst named Wen hits his spend limit in Claude. His deskmate is on vacation and offers by text to send her password so that he can finish a report from her account.

On a Claude Enterprise plan, that isn't allowed. Each seat is assigned to one named individual, and only that person may sign in to the account. Users can't share login credentials or let someone else use their account. They also can't use another user's account to get around their own spend limits or usage limits, which is exactly what Wen would be doing.

The rule covers every Enterprise seat type: the current Enterprise seat and the legacy Chat, Chat + Claude Code, Standard and Premium seats. Wen should decline the password and work only from his own account.